The code style guidelines of the xlsx skill, in the excel-demo of anthropics/claude-agent-sdk-demos, treat Python code and Excel files differently. Python generated for Excel operations should be minimal and concise, free of unnecessary comments, verbose variable names, redundant operations and unneeded print statements. The Excel files themselves should carry cell comments on complex formulas or important assumptions, documented data sources for hardcoded values, and notes for key calculations and model sections.